**Q: I keep seeing something called Metaview in the Claude marketplace. What is it for?**

Metaview is a recruiting product. Its page in the Claude marketplace on claude.com lists it as a plugin, and the page carries an "Add to Claude" button for adding it. Metaview sums itself up there in one line: "The AI platform for recruiting." That phrase is the company's own description of itself. The listing goes on to say that the plugin brings Metaview's hiring intelligence into Claude, which means working with recruiting data, conversations, candidates and outreach from inside Claude.